`output_config.effort` is worth including in Claude Sonnet 4.6 requests on the Messages API. This field controls how many tokens the model spends, and without it the request runs at the default, `high`, which can bring unexpected latency. The recommended value for most applications is `medium`, including tool-heavy workflows and code generation. Keep `high` for complex reasoning where quality matters more than speed or cost. In Python:

```python
client = anthropic.Anthropic()

response = client.messages.create(
    model="claude-sonnet-4-6",
    max_tokens=4096,
    messages=[{"role": "user", "content": "Write a function that parses CSV rows."}],
    output_config={"effort": "medium"},
)
```